Lucía, on call for a travel booking site, tried to remove a cloud bucket from her company's Claude organization and got an error back. Her first thought was that nothing had happened.

That may be wrong. The bucket is External Storage in the `draining` status, and she called Delete External Storage, one of the Claude API's beta Organization endpoints. On `draining` storage, the 400 response can mean that this delete started a removal that can't be undone.

The way to find out is to get the storage and read `status.removal_started`:

```
GET /v1/organizations/external_storage/{external_storage_id}
```

If that field is true, the removal is under way, and Lucía finishes it by deleting the storage again later with the same request as before:

```
DELETE /v1/organizations/external_storage/{external_storage_id}
```